To have a briefing waiting before the week begins, Claude Cowork can run the Productivity plugin's `/start` skill every Sunday afternoon, drawing on Calendar, Slack, Gmail and Drive and writing to a fresh Week-of folder. The feature behind this is a scheduled task, reachable from Scheduled in the sidebar or set up by asking Claude: "Set up a scheduled task: run /start every Sunday at 5:00pm, create a Week-of-<next-monday> folder under Planning, and write the week-ahead doc and per-meeting agendas there."